An IP paralegal opens a vendored charting library and finds that its license file names one license while the comments at the top of the code files name another. She needs to know how seriously to treat the mismatch. In Anthropic's claude-for-legal ip-legal plugin, the `/oss-review` skill rates that conflict 🟠 High, the second of its four severity levels, below Critical.

Two other situations earn the same rating. One is weak copyleft (LGPL, MPL, EPL and similar licenses with file-level or library-level source disclosure) that carries obligations the team hasn't set up for, such as file-level disclosure or NOTICE requirements. The other is a dual-licensed package where it is ambiguous which license the team chose. For her library, the skill tells Claude to read both the license file and the headers and report the conflict in the memo.